**What inputs can Claude send when it calls the bash tool? Trying to cover every case in my dispatcher.**

There are two fields to handle for the bash tool (`bash_20250124`) on the Claude API, both found in the `input` of the `tool_use` block.

`command` is the bash command to run. It is required unless `restart` is used:

```json
{"command": "ls -la *.py"}
```

`restart` is optional, and Claude sets it to `true` to restart the bash session:

```json
{"restart": true}
```

A restart request may arrive with no `command` at all, as the second example shows. Have your dispatcher check for `restart` before it reads `command`. Claude fills in these fields, and you don't declare them in the tool definition.